**Running Claude Opus 5 without thinking: the effort limit**

To get a response from Claude Opus 5 with no thinking, keep `output_config.effort` at `high` or below. At the levels `xhigh` and `max`, a Messages API request that tries to opt out of thinking fails with HTTP 400. The opt-out itself is the `disabled` type of the `thinking` object, written `{"type": "disabled"}`. A developer who sees that 400 can lower the effort or stop disabling thinking.